**Prefix check failure test: current model first, Claude Fable 5.2 sometimes**

The test for prefix check failures finds places where code edits `system`, `tools` or earlier messages and resends thinking blocks, a pattern that Claude Fable 5.2 answers with a 400 error. Run it before switching production traffic, against the model in use now: Claude Fable 5.1 or Claude Opus 5.5. Applications using the MCP connector without pinning a server's tool list need a second run against `claude-fable-5-2`. A tool list that changes between requests counts as an edit for Claude Fable 5.2 thinking blocks, and doesn't for blocks from the two older models.